Priya teaches piano and wants to write to local schools. She hasn't linked her email to Claude and wonders whether she can still get a series of messages to use.

She can. With no mail connector, the outreach-composer skill in Anthropic's Small Business plugin works in draft-only mode, where the deliverable is copy formatted to paste into the owner's own email. The skill tells Claude to say so without apology:

```
No mail connector, so these are drafts to paste into your own email. Send order
and timing are noted on each — I'll track what went out if you tell me.
```

Each message gets a plain header with its send day, so that Priya can work through the sequence manually. She pastes and sends each draft herself on the noted day. Claude offers to track what went out, provided that she tells it.